A mid-conversation system message is a message with the `system` role that a Claude API agent appends to `messages[]`:

```
{"role": "system", ...}
```

It replaces the practice of editing the system prompt during a session, which invalidates the prompt cache. Because the message is appended, the cached prefix stays intact. No beta header is needed, but the technique works only on models that support mid-conversation system messages.